**Runbook: moving a weekly evaluation suite to Claude API batch processing**

An evaluation suite that nobody watches in real time is a typical candidate for batch processing, in which requests are submitted together and answered asynchronously. For unattended agent work such as evaluation runs, backfills and scheduled jobs, batching is the second-largest cost lever that leaves output quality alone. Only prompt caching is larger.

**Step 1: confirm how the suite runs.** Batch processing is not available for Managed Agents sessions. Any test cases that run as such sessions stay outside the batch.

**Step 2: sort the cases by shape.** Each batch request is single-shot, meaning that no tool loop can take place in the middle of a batch. Cases with one prompt and one answer go in unchanged. Cases in which Claude calls a tool, reads the result and continues cannot be submitted in that form. Some of them can be rewritten as one request by fetching the tool inputs beforehand and placing them in the prompt.

**Step 3: leave prompt caching switched on.** The 50% batch discount covers every token in the request, cache writes and cache reads included, so it applies on top of the caching discount. Budget conservatively all the same, because cache hits within a concurrent batch are best-effort.

**Step 4: schedule with slack.** Results come back within 24 hours, and that figure is an expiry rather than a service-level agreement (SLA) on delivery time. Avoid tying a fixed deadline tightly to the batch finishing. Anything that a user is waiting on remains a synchronous request.